**Where the credentials sit in a Claude Tag Bundle listing**

Code that parses a list of a Claude Tag Bundle's credentials needs two things from the Claude API's reply: the items themselves and a way to continue. The items on the current page arrive newest first, each typed as `BetaClaudeTagBundleCredential`, in an array named `data`. The cursor for continuing, which becomes null once no page remains, is the field `next_page`. Together they form the response of the beta List Bundle Credentials endpoint.